**Our dashboard still shows Safety Cases as open long after they closed. What did we get wrong?**

*The poller asks for everything created since the last run, which seemed sensible.*

The `created_at` filter is the problem. After your job first reads a Safety Case, it can close or get a Safety Notice (a message from Anthropic), and a filter on `created_at` misses both events. That filter can even miss a new Safety Case.

Switch to `updated_at`. With Claude Platform's Safety Cases API (beta, part of the Compliance API), store the largest `updated_at` you have read and send it as `updated_at[gte]` on the next run. The result then covers Safety Cases that opened, closed, or got a Safety Notice since that time.